On Tuesday, a newsroom's tools developer archived an outdated headline-writing agent. On Thursday, the team restored Monday's database backup of its self-hosted Claude Managed Agents deployment, and the retired agent showed up again as if nothing had happened.

That is the expected result of a restore. Agents, environments, vault credentials, and sessions all return to the state they had in the backup, and everything clients wrote since the backup started is discarded. Tuesday's archiving was one of those later writes.

The fix is to repeat each change made after the backup. With the old release's server running and its sandboxes still stopped, the developer points a client at the server and archives the headline agent a second time. Other edits from Tuesday through Thursday get the same treatment, before the sandboxes start and clients return.